**Decision guide: finding a tool in the CloudBees Unify MCP Server by task**

The CloudBees Unify MCP Server is a connector that gives an AI agent direct access to CloudBees Unify. Through it, an agent can inspect components and environments, run and troubleshoot workflows, manage feature flags along with their targeting, orchestrate releases, and review security findings and policy results. The pairings below match tasks to listed tools by name.

**If the task is to start, repeat, or halt automation,** look at `automation_trigger_by_branch`, `automation_rerun`, and `automation_stop`.

**If the task is to see jobs or waiting work,** look at `automation_jobs_list` and `automation_pending_tasks_list`.

**If a manual gate needs a decision,** the pair is `automation_approve_manual_gate` and `automation_reject_manual_gate`.

**If the task changes or lists flag custom properties,** the candidates are `flag_custom_properties_add`, `flag_custom_properties_delete`, and `flag_custom_properties_list`.

**If the question concerns usage of custom properties,** choose between `flag_custom_properties_flag_usage_per_environment` and `flag_custom_properties_target_group_usage`.

**If the task involves controllers,** the two tools are `controllers_list` and `controllers_data_get`.

**If the task involves endpoints,** the two tools are `endpoint_list` and `endpoint_add`.

**If the task needs a list of actions, branches, or extensions,** each has one listed tool: `actions_list`, `branches_list`, and `extensions_list`.

Prefixes help with the search. Seven listed tools begin with `automation_`, five begin with `flag_custom_properties_`, and controllers and endpoints have two tools each.